# How to add an in-repository plugin to a Claude Code marketplace

These steps list a plugin whose files live inside the marketplace itself.

1. **Place the plugin under the marketplace root.** The root is the directory that contains `.claude-plugin/`, where `marketplace.json` is saved.

2. **Give the entry a relative-path source.** This is a plain string resolved from the root, not from `.claude-plugin/`.

   ```json
   { "name": "formatter", "source": "./plugins/formatter" }
   ```

   Start the path with `./`. A bare name is allowed when it resolves under `metadata.pluginRoot`, and `"."` by itself refers to the root. Paths containing `..` fail validation. Relative paths also cannot resolve when users register the marketplace through a `url` marketplace source, because Claude Code then fetches only `marketplace.json`.

3. **Decide where the manifest lives.** Without a `.claude-plugin/plugin.json` in the plugin, the marketplace entry is the manifest whether `strict` is `true` or `false`, and entry fields like `mcpServers`, `lspServers`, `userConfig`, and `channels` apply.

4. **Move fields if you add `plugin.json` later.** From that point the file is the manifest, so declare `mcpServers`, `lspServers`, `userConfig`, and `channels` there instead of on the entry.

5. **Check the pre-install listing.** A relative path is the only source type for which Claude Code can read `plugin.json` ahead of installation, so display values such as `description` can come from that file while users browse. If you later move the plugin to a `github` or `npm` source, users will see only the entry's fields until they install, so copy the ones you need onto the entry.

6. **Run `claude plugin validate <path>`.** It warns about unknown keys, which Claude Code otherwise ignores silently.